Enrollment in Enterprise Frontier Safeguards (EFS) on Claude Models on Google Cloud (Google managed) turns EFS on for the Google Cloud project that calls Claude. EFS, which is in beta (Preview on Google Cloud), stores retained prompts and responses in a platform's own bucket. Enrollment happens with Anthropic first and Google second. In the Verification Portal, open **Enterprise Frontier Safeguards** under **Programs** and turn on the project under **Google Cloud projects**. If the project is missing there, ask your Anthropic account team. Next, ask that team to have Google enroll the project in EFS.